A systems administrator at a logistics company is skeptical. She has heard that a coding agent can work with her company's Microsoft data platform, but her job goes beyond editing rows. She manages environments and controls access, and she wonders whether those parts of the work are included.

The Microsoft Dataverse plugin includes specialized agent skills, and its listing in the Claude plugin marketplace says they orchestrate every aspect of the Dataverse workflow. The listing names seven areas: schema authoring, record creation and updates (CRUD, meaning create, read, update and delete), bulk data import, advanced queries and analytics, solution lifecycle management, environment administration, and security and access controls. The last two areas match her daily duties, while the first five cover the work of the developers and analysts who share the same Dataverse data.